The developer of a fantasy-league dashboard wants a "Claude account linked" badge to disappear the moment a player disconnects the dashboard from their Claude account. She has built a small listener on her server and is hunting for the setting that makes Anthropic call it.

With Sign in with Claude, a beta service on Claude Platform, that call never comes: Anthropic doesn't notify an app when a sign-in connection ends. A sign-in connection is the lasting link between the app and a user's Claude account, created when the user approves offline access so the app can keep its access.

The signal arrives when the dashboard next tries a refresh. The refresh token stops working at once when the connection ends, and the refresh returns `invalid_grant`. Her refresh error handler is the place to clear the badge, treat the player as signed out, and send them to sign in again with offline access.